**One approved company, two kinds of traffic**

*Q:* A company using our Claude-based product has staff who use it in-house, and it also offers a Claude feature to the people who buy from it. Anthropic approved its zero data retention (ZDR) application, so I planned to switch everything from that company to our ZDR workspace.

*A:* Split it instead. When an approved end customer serves Claude to its own customers, only its internal use gets ZDR. On the Claude API, route the staff's in-house requests through the workspace with ZDR once the user profile's `data_retention_exemption` status is `active`. Its other requests stay in the workspace with 30-day retention. A request sent through the wrong workspace returns no error, so your routing has to make the distinction.